Not knowing which Zoom MCP connector applies to a task has a stated starting point, which is `/setup-zoom-mcp`. Having no connection at all is also covered: when a command or skill refers to connectors, the instruction is to carry on with the reference docs in standalone mode. Both pieces of guidance come from the CONNECTORS.md file of the Zoom Plugin for Claude.